**The `anthropic-user-profile-id` header on Get Review Item**

`anthropic-user-profile-id` is an optional header of `GET /v1/compliance/review/items/{item_id}`, the Claude API's beta Compliance API call for reading a flagged message. It carries the ID (`uprof_...`) of the user profile that the message was recorded with. Send it for a message recorded with a profile, and omit it for one recorded with none. `anthropic-version` and `anthropic-beta` are also optional headers.

```bash
curl https://api.anthropic.com/v1/compliance/review/items/$ITEM_ID \
    -H 'anthropic-version: 2026-10-21' \
    -H "anthropic-user-profile-id: $USER_PROFILE_ID" \
    -H "Authorization: Bearer $ANTHROPIC_API_KEY"
```